**API additions in Anthropic Java SDK 2.12.0**

Anthropic Java SDK 2.12.0, released on 2026-01-29, added support for one model and four capabilities in a single API entry. The model was Claude Opus 4.5. The capabilities were Effort, advanced tool use features, Autocompaction and Computer Use v5. Versions of anthropic-sdk-java up to 2.11.0 (2025-11-14) predate these additions.